**Setting up a repository added mid-session in Claude Code**

Suppose you are partway through a Claude Code session and bring in a second repository with `/add-dir`, and you want its dependencies installed automatically. A hook, meaning a handler that Claude Code runs at a set point in its lifecycle, can do that preparation once the add has happened. The same hook fires when an SDK client adds the directory through the `register_repo_root` control request. Register the handler under the `DirectoryAdded` event.